**What are the calls for starting up, joining and leaving a session in the Zoom Video SDK for Web, and what arguments do they take?**

They live on `VideoClient`, the SDK's singleton client. The Zoom plugin for Claude lists these signatures:

```
init(language, dependentAssets, options?)
join(topic, token, userName, password?, timeout?)
leave(end?)
on(event, callback)
off(event, callback)
```

`init` initializes the SDK, with an optional options object. `join` enters a session given a topic, token and user name, with password and timeout optional. `leave` either leaves or ends the session and takes an optional `end` argument. Those three each return an `ExecutedResult`. For events, `on` subscribes a callback and `off` unsubscribes it; both return `void`.